At the last meeting where hospital department heads compared ratings, Owen noticed that one manager had paraphrased the top rating loosely and another had scored someone on a quality the framework never mentions. The ratings could not be lined up.

Owen is building a `/manager-review` skill in Claude Cowork, a reusable review process for managers, and the fix is to say what it must not make up. His prompt includes this sentence:

```
It should quote our rating definitions verbatim and never invent criteria that aren't in the framework.
```

The instruction keeps the skill anchored to the document in his working folder, the folder on his machine that holds the framework and rating definitions and that Claude can access through the Claude desktop app. Calibration then compares like with like.